Most requests to a procurement agent are handled through custom supplier tools that it introduces on the fly. One supplier has only a website, so the developer tries to introduce browser control the same way and receives a 400 error.

On Claude Platform's Messages API, a `tool_definition` inside a system message's `tool_addition` block can carry a custom tool or an Anthropic-defined client or server tool. During the beta, the computer use and browser use tools are excluded, and the error says so. They must be declared in `tools` and added by reference, using the declared name:

```json
{
  "role": "system",
  "content": [
    {"type": "tool_addition", "tool": {"type": "tool_reference", "name": "..."}}
  ]
}
```

Declaring a tool with `defer_loading: true` withholds it until that block appears. The `inline-tools-2026-09-15` beta header covers both by-value and by-reference additions on supported models such as `claude-opus-5-6`.